Phase 1 of the Decision Tree Navigation skill in Anthropic's bio-research plugin is called "Map Your Decision Tree", and it has the researcher identify four things about a project. The initial plan is the intended path. The branch points are places where alternative paths might emerge. The decision criteria are what determines which branch to take. The fourth item is new information that could change the landscape.